**We're hiring remotely across the UK, the Nordics, the Baltics and western Europe. Where can new hires get to Claude?**

Claude can be accessed in nineteen countries across Western and Northern Europe. The United Kingdom and Ireland are both supported. All five Nordic countries are covered: Denmark, Finland, Iceland, Norway and Sweden. So are the three Baltic states, Estonia, Latvia and Lithuania. On the western side of the continent, Claude is available in Austria, Belgium, France, Germany, Liechtenstein, Luxembourg, Monaco, the Netherlands and Switzerland. For a candidate based elsewhere in Europe, check their country in the Claude Help Center article "Where can I access Claude?".